An empty required-key set is a rejection condition for a newly fetched checkpoint of the Access Transparency transparency log (beta, Compliance API). Required keys are the ones whose signatures the verifier demands, and the set can end up empty when, for example, the verifier supports none of the algorithms. Having nothing to check is never treated as success. The same checkpoint is also rejected when a required key has no signature line on it, or when that line's signature does not verify.